**We run on Bedrock, so why do our traces say `anthropic`?**

*Q: Our Claude Code traffic goes through Amazon Bedrock, yet `gen_ai.system` reads `anthropic` on every model request span. Did we misconfigure the provider?*

Not necessarily, because that attribute can't tell you. On the `claude_code.llm_request` span, `gen_ai.system` is always `anthropic`, whichever provider serves the request. The attribute that varies is `gen_ai.provider.name`, which spans from the tracing beta include on Claude Code v2.1.300 or later. It reads `aws.bedrock` for Amazon Bedrock or its Mantle endpoint, `gcp.vertex_ai` for Google Cloud's Agent Platform, and `anthropic` in every other case. If your setup is on Bedrock and a recent enough version, look for `aws.bedrock` there, and break dashboards down by `gen_ai.provider.name`.